**Q: Logging out and back in is harmless and fixes most auth errors, so I'll just do that for my 401 in Claude for Outlook. Any reason not to?**

Two reasons. Logging out of the Claude for M365 add-in deletes saved Outlook conversations, and on a third-party platform it doesn't fix a 401 while the connection details and the sign-in stay the same.

Do the checks first, even if the error itself says to sign out. On an LLM gateway, confirm the token with IT. On a direct-cloud connection, verify that your Entra ID account is in the assigned group, that it's assigned to the enterprise application if assignment is required, and that the OIDC trust or OAuth client is configured correctly.